**Script-based feedback loops in Agent Skills**

A script-based feedback loop, used in Agent Skills on Claude Platform that include code, runs a validation script immediately after an edit and blocks the next step until the script passes. This example Skill workflow edits a Word document's XML, validates and rebuilds with Python scripts, and finishes with a test:

```markdown
## Document editing process

1. Make your edits to `word/document.xml`
2. **Validate immediately**: `python ooxml/scripts/validate.py unpacked_dir/`
3. If validation fails:
   - Review the error message carefully
   - Fix the issues in the XML
   - Run validation again
4. **Only proceed when validation passes**
5. Rebuild: `python ooxml/scripts/pack.py unpacked_dir/ output.docx`
6. Test the output document
```